Before a release, Hana, a team lead, wants alerts for five things: recursive deletes, leftover debug output, dynamic code execution, wide-open permissions and key assignments. She would rather start from worked expressions than invent her own.

The hookify plugin in anthropics/claude-plugins-official shows a message when a rule's regex pattern matches, and its writing-hookify-rules skill gives an example for each case:

```
rm\s+-rf         Matches: rm -rf, rm  -rf
console\.log\(   Matches: console.log(
(eval|exec)\(    Matches: eval( or exec(
chmod\s+777      Matches: chmod 777, chmod  777
API_KEY\s*=      Matches: API_KEY=, API_KEY =
```

The `rm` and `chmod` patterns use `\s+`, one or more whitespace characters, so an extra space does not hide the command. The key pattern uses `\s*`, zero or more, so it matches whether or not a space precedes the equals sign. In `(eval|exec)\(`, the `|` offers either word and `\(` is a literal parenthesis.